Forking is the route for anyone who wants dependency mappers suited to their own ecosystem from the Claude Code Migration Kit. Its README welcomes forks and adaptation of the mappers, but contributions back to the repository are not accepted, because the kit is reference code published as a blog companion. The license is Apache-2.0, and the code is on GitHub at anthropics/code-migration-kit-with-claude-code.